**OpenAlex connector: search modes and citation tracing**

The OpenAlex connector for Claude, which queries the OpenAlex index of scholarly research, supports two ways of searching. One is keyword search with Boolean operators. The other is semantic search, in which the user describes the goal in a sentence and receives papers that match its meaning. The connector can also follow citations in both directions, tracing who cites a given paper and what that paper builds on.